A GitHub administrator at a media company hears that Anthropic has added new agents for pull requests. His team already uses Claude's Code Review, and he worries that something will begin working on fixes or approving changes in his repositories before anyone has agreed to it.

With Claude Ship, nothing changes until one of the new agents is added. Each has its own gate. PR Steward, the agent that works on review feedback, failing checks and merge conflicts, stays off until an admin turns it on. Claude Approvals, the agent that applies a team's approval policy, runs only on repos that have a policy file.

His audit is short. If no admin has turned PR Steward on, it is off. If a repo holds no policy file, Claude Approvals doesn't run there.